In-house workflows are referenced by ID, unlike Anthropic's pre-built skills, which go by names such as `"xlsx"`. Once your organization has created a skill via the Skills API, take its ID, which looks like `skill_abc123`, and place it in the `skills` array of a Claude Managed Agents (beta) agent. The entry is marked with the type `"custom"`:

```json
"skills": [
  {"type": "custom", "skill_id": "skill_abc123", "version": "latest"}
]
```